**Q: We host Claude Code sessions on our own runner. A session sometimes goes idle while processes it started are still going. Any way to keep it around?**

Claude Code 2.1.311 added two options to `self-hosted-runner` for this case:

```
--hold-idle-file
--max-hold-min
```

Their purpose is to keep an idle session while your host reports processes that the session left running. The condition matters: the hold is tied to your host reporting those leftover processes, so it concerns idle sessions with work still running. Both options belong to `self-hosted-runner` and first appear in the changelog under 2.1.311.